**Q: I'm new to administering Claude Enterprise. What do people actually use the Compliance API for, and why did adding Cowork and Claude Code matter?**

According to Anthropic, security and compliance teams rely on Claude's Compliance API to see how Claude is used across their organization. The two purposes Anthropic names are audits and eDiscovery, and it says teams get this visibility without deploying separate logging infrastructure for each surface where Claude runs. On why the addition mattered, Anthropic said in its August 11, 2026 announcement that extending coverage to Claude Cowork and Claude Code "closes a gap," because sessions from those two products now show up alongside Claude chats.